**`role: "system"` messages and the error's position**

A `role: "system"` message in a Claude API history, or a second message of the same role in a row, is counted by the "bound to a different conversation" error as part of the message before it. The position the error names can therefore be lower than the index in your array. When fixing this prefix check error by hand on a preserved-thinking model such as `claude-sonnet-5-6`, remove every `thinking` and `redacted_thinking` block from such a history. The `path` of an `input_transformations` entry differs: it counts every message separately.